The `keys` array in `"jwks": {"type": "inline", "keys": [...]}` holds the signing keys that an Anthropic federation issuer trusts for SPIRE workloads calling the Claude API. Fill it with the contents of the `keys` array returned by SPIRE's OIDC Discovery Provider:

```bash
curl https://oidc-discovery.prod.example.com/keys
```

Such an issuer still carries an `issuer_url`, yet Anthropic makes no attempt to connect to it. The URL is only compared with the `iss` claim of the JWT-SVID, the workload's signed identity token. Any stale key left in the array stays trusted indefinitely.